**Three conveniences that cost a harness its cache**

A coding agent on Claude Fable 5.1 adds "run the linter" to each request and deletes the line afterward. It also swaps its oldest turns for a short digest and rewrites its system prompt when the task changes. Every one of these moves alters content that was already sent, so cached content stops being valid from the altered spot onward. The same moves also make later thinking blocks fail the Claude API's prefix check, which requires the system prompt, tool list and earlier messages to stay the same.